In voice mode, Inference hooks send both prompts and tool calls to a Claude Enterprise organization's endpoint, the AI security server that returns allow or deny verdicts. Coverage is incomplete: a small share of tool calls isn't sent, so the hook should not be the organization's only control for voice. Denials also look different there. The voice call usually ends with a general error message, and the deny reason that the server supplied isn't displayed.